Over chat, the AWS administrator for a guitar-practice app asks a developer to "send the workspace's value for the `<COMPARTMENT_UUID>` blank." The developer knows the workspace only by its name and its `wrkspc_` identifier, and neither is what the blank wants.

The value is the compartment ID, which the sample key policy for customer-managed encryption keys (CMEK) on Claude Platform on AWS requires. It can be found in two places.

In the Claude Console, the developer opens the Data retention page at platform.claude.com/data-controls/retention and chooses the workspace in the dropdown menu at the top. **Compartment ID** is shown under **Encryption key**, ready to copy. Selecting the right workspace comes first, since the ID belongs to that workspace.

Through the API, the Get Workspace endpoint returns the same value in its `compartment_id` field.